**Creating a Claude Managed Agents agent inside an HTTP handler (Go)**

*My Go handler calls `client.Beta.Agents.New` and then starts a session on each incoming request. It works, so is anything wrong with it?*

Move the create call out of the handler. In Claude Managed Agents, agents are persistent, reusable objects, and `Beta.Agents.New` in the Anthropic Go SDK should not run in the request path. For production, creating the agent is a setup step. The handler should only read the agent ID that setup stored and pass it to `client.Beta.Sessions.New`, which starts a session, meaning one run of that agent.

Creating agents from Go code is meant for cases where you must provision programmatically, and even then it belongs in setup. The recommended route is to keep agent definitions in version-controlled files and sync them with the `ant apply` CLI command.